Lena runs a two-step Python script for her translation agency. The first call asks Claude to draft a glossary, and the second asks it to refine "the glossary you just wrote." The second call has no idea what she means, so she has been pasting the first answer into the second prompt by hand.

In the Python Agent SDK, `query()` starts a new conversation on each call unless `continue_conversation=True` or `resume` is passed in `ClaudeAgentOptions`, the configuration object. Setting the first of these removes her workaround:

```python
import asyncio
from claude_agent_sdk import query, ClaudeAgentOptions


async def main():
    options = ClaudeAgentOptions(continue_conversation=True)
    async for message in query(prompt="Refine the glossary you just wrote", options=options):
        print(message)


asyncio.run(main())
```

With `query()`, continuing a chat is always this manual step. If her script grows into many rounds, the SDK's `ClaudeSDKClient` class continues the chat automatically.